**Order of waiting permission prompts**

Waiting permission prompts in Claude Code were reordered in version 2.1.287, released October 1, 2026, to show the oldest first. As a result, a newly arrived prompt no longer covered the one that the user was reading. One exception remained: a prompt with a countdown still opened on top of the others.